While iterating on a spreadsheet cleanup assistant, a developer keeps adding print statements to decode the event stream, just to see which tools ran. A colleague's link to the run showed him only "Session not found".

Every Claude Managed Agents session has a live trace view in the Anthropic Console at `https://platform.claude.com/workspaces/{workspace}/agents/sessions/{session.id}`, where tool calls and messages stream in real time. Printing that link after creation spares him the parsing.

The `{workspace}` part explains the broken link. The value `default` works only when the API key belongs to the organization's Default workspace. Otherwise the workspace's ID is needed, and the session response does not carry it. He reads it from the Console URL bar or keeps it as a config value. In TypeScript, with `workspace` taken from his config:

```ts
const session = await client.beta.sessions.create({
  agent: agent.id,
  environment_id: environmentId,
});
console.log(
  `https://platform.claude.com/workspaces/${workspace}/agents/sessions/${session.id}`,
);
```